**The `metrics` list in hill-climbing `_state.json`**

`metrics` declares the eval's scores to the report in the `/claude-api hillclimb` workflow, which iterates on a Claude-powered app against a fixed eval. Each entry has an `id` and a `kind` such as `binary`, `judge` or `float`, and may add a `label` or `"better": "lower"`. The list is optional: when `_state.json` omits it, metrics are inferred from the union of grade keys in `results.jsonl`, the per-case results file.

```json
{ "metrics": [
    {"id": "pass",      "kind": "binary", "label": "Pass"},
    {"id": "quality",   "kind": "judge"},
    {"id": "verbosity", "kind": "float",  "better": "lower"}
] }
```